**Leftover files from another session**

A developer testing a subtitle-formatting agent sees something odd. A session working on a new video finds output files that an earlier session wrote for a different one. She runs a single self-hosted worker for Claude Managed Agents (beta), set up as in the quickstart.

Her deployment uses the in-process pattern. A worker is the process on her host that claims sessions from the queue. With in-process execution, the worker that claims a session also runs that session's tool calls, and it does so in one shared working directory, such as `/workspace`. Her sessions are using the same directory, which explains the leftover files.

If sharing a directory is fine for her internal tool, she can stay with in-process execution. If each video job should begin with a fresh filesystem, the other option is sandbox per session, in which a poller launches a new sandbox for every session that it claims.